**Containers are up, the member signed in and asked Claude to use a tool, and I checked straight away. The proxy log has no matching entry. Can I still sign off on this Claude Enterprise MCP tunnel (Docker Compose)?**

Not yet. Sign-off needs a `request completed` line in the log of `mcp-proxy`, the stack's proxy, with the connector's hostname in `request_host` and `200` or `202` in `status` at the time of the call. A missing line leaves the tunnel unverified, and so does a line with any other status for that call. In both cases, the next job is finding where the request failed. The log check covers only the last 2 minutes, so confirm that you ran it inside that window.